**Listing only the sandbox containers for self-hosted Claude Managed Agents**

*Docker veteran, new to this stack. What's the filter for seeing just the containers where sessions run their tools?*

Filter on the `cma-server.sandbox` label:

```bash
docker ps --filter label=cma-server.sandbox
```

In the Docker Compose stack, workers run each session in a sandbox container of its own, and this command lists those containers. Their names start with `cma-sandbox-`. If you ask an agent to run `hostname` with the bash tool, the container it reports shows up in this list. Timing matters, since a sandbox container exits roughly a minute after a turn ends. If nothing appears, send the session another message and rerun the command while the agent is replying.